**Dependency bot wants to bump `anthropic` (Python) to 2.0.0. Is that a routine merge?**

We call Claude directly and through Amazon Bedrock.

**Answer:** Treat it as an API migration. Earlier SDK and CLI versions sent `anthropic-version: 2023-06-01` on every request. The versions built for `2026-10-21`, such as Python SDK 2.0.0, send `2026-10-21`, and their Amazon Bedrock and Google Cloud clients do too. All the breaking changes then apply. Removed parameters like `temperature` and old field names are also gone from SDK types and from the CLI's flags and output.

One Bedrock caution: `2026-10-21` is available there only for Claude 4.7 and later models. For Bedrock calls to a model numbered 4.6 or lower, stay on your current SDK version until you switch them to a Claude 4.7 or later model.